The bash tool in the Claude API gives Claude a command-line session and nothing graphical. Claude replies with a `tool_use` block naming a shell command, the application runs that command, and the output goes back in a `tool_result` block. GUI applications, meaning programs with a graphical user interface, can't be run in this session. It suits command-line work such as builds, tests, scripts and file management.